**Over-smoothing in spatial deconvolution results**

Over-smoothing is the stated explanation when a spatial deconvolution, which estimates cell type proportions per spot using single-cell data as a reference, assigns one and the same cell type to every spot. Checking how diverse the single-cell reference is and adjusting the model's parameters are the two recommended responses. The advice appears in Anthropic's bio-research plugin (GitHub repository anthropics/knowledge-work-plugins), where the scvi-tools skill's spatial deconvolution reference files it under the issue "All spots same type".